An office manager remembers that several agreements were revised a few weeks ago, but he cannot recall the file names or which folders hold them. His company keeps its documents in Voltn, the European file sharing and collaboration platform, and has the Voltn connector for Claude. The connector finds documents in three ways: by name, by the full text inside them, or by meaning. It also supports date filters, which narrow results to a period of time. The example query in the connector's marketplace listing is close to his own problem: "the contracts updated last month". He can put a request like that to Claude in plain words, without knowing any exact title, and have the connector look for matching files in his Voltn space.